A `user_logged_out` entry whose `organization_id` holds a linked organization's ID, and whose `id` differs from the original record's, is a copy in the Compliance API Activity Feed. The original sign-out belongs to the member's account, and only a key for the parent organization returns activities of that kind. Copies of sign-ins and sign-outs are what the feed returns instead when the request uses a key for one linked organization.